A mentor reviewing a trainee's finished project plan wants a short list of qualities to judge it by. Skill 8, Integration and Synthesis, in the scientific-problem-selection skill of the Bio-Research plugin (anthropics/knowledge-work-plugins), lists seven key principles she can apply. Integration, not duplication, means each skill output serves a purpose in the whole. Story over catalog means communicating choices, not just facts. Passion matters, because authentic enthusiasm is persuasive. A living plan evolves and is revisited quarterly. Alignment means that project, values and career fit together. Preparation means contingencies have been thought through. Communication means the researcher can pitch the project clearly to anyone. The mentor goes through the plan one principle at a time, noting for instance where a passage repeats an earlier document or lists facts without explaining the choices behind them.